**Three ways a summary number can mislead in Claude agent experiments**

An agent experiment produces many attempts, and the figure chosen to summarize them shapes the conclusion. Anthropic's measurements on the Claude API give three examples.

*The mean and the median can disagree.* On September 24, 2026, Anthropic ran Claude Opus 5.5 on 70 internal research-level physics problems adapted from the CritPt benchmark, with four attempts per problem. The change under test had two parts: a sentence telling the agent that time matters, and a clock showing elapsed seconds, such as `[elapsed 252s]`, added before each request. A single agent's average time dropped 14%. One problem accounted for the entire drop, because on it the agent without the sentence and clock spent roughly half an hour per attempt running code. With that problem removed, average time was about equal in both configurations. The typical problem, defined as the median of the per-problem ratios, took 7% less time and cost 4% less.

*A saving can hide a loss in quality.* The same single agent scored 3.0 points lower out of 100, with a 95% interval of 0.4 to 5.6 points lower. A team configuration, in which a lead agent can start helpers, showed no clear score change, and its time on the typical problem moved by 3% or less.

*A few runs can overstate a gain.* In searches on the tau2-bench retail tasks on September 6, 2026, a prompt edit for Claude Sonnet 5 reached 79.8% over two runs and 74.3% over three fresh ones. Another edit, in a second search that started from Claude Sonnet 5, went from 79.8% to 73.7%. Repeats of an unchanged starting configuration varied by as many as 5 of the 57 held-out tasks.